# `/rewind` in Claude Code

`/rewind` is the Claude Code command that undoes Claude's work by rolling back to an earlier checkpoint. A checkpoint is a point you can return to, and Claude Code takes one automatically at every prompt you send, so there is nothing to create in advance.

```
/rewind
```

Committed work is the exception. For anything already committed, use a normal `git revert` instead of `/rewind`.